Seven labels cover the ways a litigation matter can end. A `settled` matter needs the counterparty, dollar amount and structural terms, while `dismissed` notes prejudice or its absence and the mechanism. For `judgment-for-us` the details are stage and appeal exposure, and for `judgment-against-us` they are stage, appeal status and crystallized exposure. A matter `withdrawn` by the counterparty records the circumstances, a `consolidated` one gives the slug of the parent it merged into, and `other` takes an explanation. These are the resolution types of the matter-close skill in the litigation-legal plugin, in Anthropic's claude-for-legal repository.